**One value, two YAML spellings**

YAML accepts `field: value` and also `field: "value"`, so a Claude Code plugin hook that reads frontmatter from its settings file with `grep` and `sed` may receive a value wrapped in quotes. Piping the result through `sed 's/^"\(.*\)"$/\1/'` removes those outer quotes. multi-agent-swarm applies it like this:

```bash
AGENT_NAME=$(echo "$FRONTMATTER" | grep '^agent_name:' | sed 's/agent_name: *//' | sed 's/^"\(.*\)"$/\1/')
```

The plugin-dev plugin-settings reference lists this step among its best practices under the name quote handling.